`image.pullPolicy: IfNotPresent` removes a default dependency in self-hosted Claude Managed Agents on Kubernetes, where sandboxes can't start while your registry is down. With this value in `cma-values.yaml`, they use images that are already on the nodes.

```yaml
image:
  registry: us-docker.pkg.dev/my-project/cma
  pullPolicy: IfNotPresent
```

The policy comes with a rule: never reuse an image tag. If you do, nodes continue to run the old image.